**`serverCommand` ignores the `env` block**

A `serverCommand` entry in Claude Code's MCP allowlist (`allowedMcpServers`) or denylist (`deniedMcpServers`) looks only at the command and its arguments. The server's `env` block plays no part in the comparison, so this entry matches a server running that command with any `env` values at all:

```json
{ "serverCommand": ["node", "server.js"] }
```

That matters because some environment variables change what `node` loads at startup. An administrator who needs to set the `env` values should define the server in `managed-mcp.json`, the file that deploys a fixed set of servers.